Summarizing the text of a PDF involves no form filling, so a bundled form guide can stay on disk. That is what happens when a Skills-supported model such as `claude-sonnet-5-5` handles the request with a custom PDF package: it issues `cat pdf-processing/SKILL.md` through bash, skips `FORMS.md`, and completes the job from those main instructions. The bash read is the act of triggering an Agent Skill, here the custom `pdf-processing` Skill, which is separate from Anthropic's pre-built `pdf`.